**Q: Writing a small Go helper: input is an existing Managed Agents session and a new `ghp_` token for its mounted repo. What goes in the body?**

Two calls go in the body. A repository mounted on a Claude Managed Agents session (beta) is a session resource with its own ID, so you first list the session's resources to get that ID. Then you update the resource with the new token:

```go
listed, err := client.Beta.Sessions.Resources.List(ctx, session.ID, anthropic.BetaSessionResourceListParams{})
if err != nil {
    panic(err)
}
repoResourceID := listed.Data[0].ID

_, err = client.Beta.Sessions.Resources.Update(ctx, repoResourceID, anthropic.BetaSessionResourceUpdateParams{
    SessionID:          session.ID,
    AuthorizationToken: "ghp_your_new_github_token",
})
if err != nil {
    panic(err)
}
```

`listed.Data[0]` is simply the first entry returned. When the session has several resources, make sure that the ID you pass belongs to the repository whose token you are rotating.